Only a Standard vault is available to the two-person team behind a garden-design assistant on the Claude API. Their copied key-creation command asks for `--kty oct-HSM --size 256`, an AES key, and AES requires a Premium vault.

Customer-managed encryption keys (CMEK) with Azure Key Vault also support RSA, and switching means changing just those two options. In any vault, Standard included, use `--kty RSA --size 3072` for a software-protected key:

```bash
az keyvault key create \
  --vault-name <your-vault-name> \
  --name <your-key-name> \
  --kty RSA --size 3072 \
  --ops wrapKey unwrapKey \
  --tags anthropic-org-<ORGANIZATION_UUID>=true
```

In a Premium vault, `--kty RSA-HSM --size 3072` gives a hardware-protected RSA key instead. The key name must be unused in the vault, and the organization ID goes in lowercase.

The team should weigh the choice first: Anthropic strongly recommends 256-bit AES for new keys, and moving an existing key to AES isn't currently supported.